Migrating off the `ant__` prefix in self-hosted Claude Managed Agents takes three actions. Create a new agent version in which the custom tool has a different name. Point coordinators and clients to that version. Then have clients handle both the old and the new tool name until existing sessions end. The work is needed because releases after 0.17.0 disallowed custom tool names that start with `ant__`, and an agent with such a tool can't start sessions.